Destination and certificate lifetime can be set on both setup commands for MCP tunnels on Claude Platform (research preview), through `--output` and `--cert-duration`. The Claude API base URL (`--api-url`), the tunnel to attach to (`--tunnel-id`) and the token rotation trigger (`--token-version`) bring the total to five for `setup init`. A threshold for skipping renewal (`--renew-before`) is the third and last flag of `setup renew-cert`.